**Q: Why did the container in the riv2025 long-horizon demo die without any error during issues #20 and #21?**

The cause was an IAM role mismatch. According to the CLAUDE.md of the archived `riv2025-long-horizon-coding-agent-demo` repository, CDK deployed its policies to the `AmazonBedrockAgentCoreSDKRuntime-*` role, while the AgentCore container runs as `claude-code-agentcore-role`. With the policies attached to the wrong role, the container silently crashed. The fix was made in the Makefile: `AGENTCORE_ROLE_NAME` and `VPC_ID` were added as defaults for the `deploy-infra` target, so this command passes the correct values automatically:

```bash
make deploy-infra
```